**The `cma_ph_` placeholder and the gateway check**

`cma_ph_` is the prefix of the placeholder that a self-hosted Claude Managed Agents sandbox holds in place of an environment variable credential's secret. It helps you check the egress gateway, the proxy that substitutes the real value. Create a session with the credential's vault, and ask the agent to run these commands, written for a `GITHUB_TOKEN` credential that lists `api.github.com`:

```bash
printenv GITHUB_TOKEN
curl -sS -H "Authorization: Bearer $GITHUB_TOKEN" https://api.github.com/user
```

`printenv` shows the `cma_ph_` value. The `curl` call returns the profile of the token's GitHub account, since the gateway swapped in the token.